**Our team keeps everything in Benchling. If we hook it up to Claude, can people suddenly see projects they were never allowed to open? And can we check where an answer came from?**

Existing access permissions are maintained. The Benchling connector, part of Claude for Life Sciences, links Claude to your Benchling R&D platform data without changing those permissions. Scientists can ask questions about the data and receive clear summaries in return. For checking, those summaries link back to the source experiments, notebooks and structured records, so a reader can follow a statement to the original entry in Benchling and confirm it there.